**Retrying until the fields line up**

An event-ticketing site sends venue descriptions to Claude and expects back a record with name, capacity and address. Its import job wraps the call in a loop: validate the reply, and if a field is missing or misnamed, ask again.

Structured Outputs in the Claude API targets this problem by enforcing a schema, a formal description of the shape the output must take. The setting that controls it is:

```
output_config.format
```

The developer describes the venue record as a schema and uses `output_config.format` for it, instead of depending on prompt wording and repeated attempts.

Structured Outputs involves compiling a grammar and caching it. That compile-and-cache behavior is part of how the feature works, so the ticketing team should understand it before reworking the import job around schema enforcement.